**Five wrong assumptions about retiring an MCP tunnel in Claude Enterprise**

*"An unused tunnel winds down by itself."* It doesn't. The tunnel stack, which is the software installed for the tunnel on your cluster or host, continues to run until someone removes it. The tunnel's tokens and its certificate authority (CA) sit on that cluster or host for just as long.

*"One person does it all from one place."* The work has two sides. An Owner or Primary Owner acts in claude.ai, removing connectors and archiving, and the operator runs commands on every install of the stack.

*"Archiving kills the tokens."* Archiving leaves tokens unrevoked. On the tunnel's page under **Organization settings > Tunnels**, the Owner first chooses **Revoke** from the three-dot menu of each entry in **Connect tokens** and **Setup tokens**.

*"We can unarchive it later."* The **Archive** action, in the three-dot menu at the top of that page, is permanent, and it cuts off the tunnel's clusters and hosts.

*"Removal fits any tunnel we want gone."* A suspected compromise has its own response procedure, which replaces removal. If some other cluster or host will go on serving the tunnel, follow the procedure for removing one cluster or host. For a research preview tunnel, read "Upgrading from research preview" first; you recognize one by a **Beta** badge, a **Beta token**, or a missing **Connect tokens** section.

One task is left after archiving. Every install still stores credentials, and they are deleted so that a new install doesn't pick up the old CA. A Docker Compose install keeps them in `data/`, which is removed by full path to spare other directories with that name:

```bash
sudo rm -r /path/to/mcp-tunnel/data
```

Backups of these credentials are deleted once no install uses the CA.